When a member of a HIPAA organization decides to move Claude Design projects over to claude.ai artifacts, having first been presented with a statement about that move, the decision leaves a record in the Compliance API. The member's choice is captured as either "move" or "unspecified" in a field named `action`. Among the activities listed by `GET /v1/compliance/activities`, this event carries the type `design_project_statement_accepted`.